A build engineer reading the CI results for the Anthropic SDK for TypeScript sees the ecosystem tests spread across several jobs. She wonders whether any sample project runs in both kinds of job or gets left out.

Neither happens, because of how the `--only` flag of `pnpm test:ecosystem` divides the projects. `--only node` keeps the projects whose `project.json` sets `perNodeVersion`, the field that marks a project to repeat for each Node major under `--node-versions`. `--only non-node` keeps the others. The two sets never overlap and together cover every project.

```sh
pnpm test:ecosystem --only node
pnpm test:ecosystem --only non-node
```

CI runs the tests from `.github/workflows/ecosystem-tests.yml`, split into one `--only node` job per Node major and one `--only non-node` job.